**`workspace_id` on a federation rule (Anthropic Terraform provider)**

`workspace_id`, set on the federation rule itself, enables that rule in a single workspace. Further workspaces are added one at a time, each by its own `anthropic_federation_rule_workspace` resource. `applies_to_all_workspaces = true` changes the picture: the rule is then enabled in every workspace regardless of what its `workspace_ids` list contains. In that mode, creating or destroying an `anthropic_federation_rule_workspace` edits the list and has no other effect.